**`roundedCorners`, `overlay` and `delete` on openpyxl charts**

These three chart settings are ones Anthropic's xlsx skill tells Claude to set to `False` on every new openpyxl chart. `.overlay` applies to the legend and to each title the chart was given. The two `delete` lines apply only to charts with axes, so pie and doughnut charts skip them.

```python
chart.roundedCorners = False
chart.legend.overlay = False
chart.title.overlay = False
chart.x_axis.title.overlay = False
chart.x_axis.delete = False
chart.y_axis.delete = False
```

Without them, Excel may round the frame, draw the title or legend over the plot, or draw no axes.